Seeing no work item in the `stopping` state tells you that one pre-upgrade step for self-hosted Claude Managed Agents is complete. In that step, you gracefully stop sessions one by one, addressing the requests to your server instead of `api.anthropic.com`. It applies only if you run workers outside the Kubernetes sandbox chart or outside the Docker Compose stack.